A developer at a car dealership is adding video walkarounds to a Nuxt 3 site. He needs the video library to load only in the visitor's browser while staying easy to reach from a page.

According to the framework-integrations guide in the Zoom plugin for Claude (anthropics/knowledge-work-plugins), the Zoom Video SDK must run client-side. For Nuxt 3 the guide shows a client-only plugin, a file ending in `.client.ts`, which uses `defineNuxtPlugin` to provide the SDK under the name `zoomVideo`.

```typescript
// plugins/videosdk.client.ts
import ZoomVideo from '@zoom/videosdk';

export default defineNuxtPlugin(() => {
  return {
    provide: {
      zoomVideo: ZoomVideo,
    },
  };
});
```

A page then takes it from `useNuxtApp()` as `$zoomVideo`, with a dollar sign, and calls `$zoomVideo.createClient()`.

```vue
<!-- pages/video.vue -->
<script setup>
const { $zoomVideo } = useNuxtApp();

// Use $zoomVideo.createClient() etc.
</script>
```